`request_id` is the value to give support when resending a failed upload to the Claude Platform Plugins API does not resolve the problem. Before that point, space out the attempts: wait with backoff between one Create a plugin or Create a version upload and the next. The limit is yours to choose. Once you reach it, stop uploading and contact support with the ID.